Moving from a working demo to live customer conversations changes what a Claude support agent needs underneath it. Python functions callable within a Streamlit environment are enough to illustrate how the chatbot works. For a real-time support deployment, the code is instead exposed so that a web interface can send it user input, for example over HTTP through Flask or FastAPI. The requirement for that deployment is an API service.